Hooks are scripts that Claude Code runs at specific points in a session, and the environment variables they save per session through `CLAUDE_ENV_FILE` are lost if you delete `~/.claude/session-env/`. Past Remote Control sessions point to their attachments by path, and those attachments go away with `~/.claude/uploads/`. When you recall an earlier prompt that included pasted text, that text will be missing if you have deleted `~/.claude/paste-cache/`.